Oskar administers his company's Microsoft Foundry resource and has been asked for the revision history of a contract-summary skill. His draft command points at the resource host followed directly by `/v1/skills`, with the key sent as a bearer token, and he wants to confirm the form before running it.

Two parts of that draft differ from the Microsoft Foundry form of List Skill Versions, an endpoint in the Claude API beta reference. The path begins with an `/anthropic` prefix, and the Foundry key goes in an `api-key` header:

```bash
curl https://$ANTHROPIC_FOUNDRY_RESOURCE.services.ai.azure.com/anthropic/v1/skills/$SKILL_ID/versions \
    -H 'anthropic-version: 2026-10-21' \
    -H "api-key: $ANTHROPIC_FOUNDRY_API_KEY"
```

His resource name forms the first part of the hostname, ahead of `.services.ai.azure.com`. With the resource, key and skill ID set, Oskar can run the corrected GET request.